`issue-poller.yml`, `agent-builder.yml` and `deploy-preview.yml` are the three GitHub Actions workflows listed in the workflow table of the riv2025-long-horizon-coding-agent-demo's CLAUDE.md, an archived project in which an agent builds apps from GitHub issues. The poller runs on a cron every 5 minutes, finds approved issues and triggers the agent builder. The agent builder runs on `workflow_dispatch` from the poller and invokes a Bedrock AgentCore session. The preview workflow runs on a push to the `agent-runtime` branch, building the generated app and deploying it to CloudFront.